Computer use approvals in Claude Code were given time limits in version 2.1.335 (December 3, 2026). An approval ends after 2 hours without computer use. For the clipboard and system shortcuts, the idle limit is shorter, at 30 minutes. Regardless of activity, an approval always ends 24 hours after you give it.